A card grid can respond to screen width without any media queries. The method relies on CSS Grid, with `auto-fit` and `minmax()` letting the items fill the available space automatically:

```css
grid-template-columns: repeat(auto-fit, minmax(300px, 1fr))
```

For most card grids, though the claim is not made for all of them, this line provides the most flexible responsive behavior. That judgment comes from Anthropic, in the FAQ of "Build responsive web layouts", published on October 10, 2025.